Vylo's connection to Claude is read-only. The Claude marketplace listing for Vylo, a product that records meetings and writes notes, spells out what that means: "Claude can see your meetings, summaries and transcripts, and can change nothing." Three kinds of material are therefore visible to Claude, namely meetings, summaries and transcripts, and none of it can be altered by Claude.